**Q: Our team passes a lot of documents around in Webex, so I'm curious how files are handled when it's hooked up to Claude. And is there anything for webhooks?**

Files have three dedicated tools in the Webex Suite MCP, the integration listed in the Claude marketplace as Webex for Claude: `webex-upload-file`, `webex-download-file` and `webex-share-file`. The listing's description of messaging says that you can share or download files without opening Webex, and the tool list adds uploading. For webhooks, the integration includes one tool, `webex-manage-webhook`. These four tools are among the sixteen with the `webex-` prefix, out of 21 tools in total.